Agents in Claude Managed Agents are versioned, and a session sometimes has to run on one exact version. The plain ID string in `OfString` does not express a version, so Go code passes a pointer to `anthropic.BetaManagedAgentsAgentParams`, setting both `ID` and `Version`, in the `Agent` union given to `client.Beta.Sessions.New`. Which field of `BetaSessionNewParamsAgentUnion` holds that pointer depends on the Anthropic Go SDK release. Through 2.16.0 it is the plural `OfBetaManagedAgentsAgents`, and after 2.16.0 it is the singular `OfBetaManagedAgentsAgent`.